**Seeing exceptions first when asking Claude to review a credit**

An underwriter who wants to look over problems before a workbook changes can build that order into the request to Claude. The request spells out four tasks: retrieving three years of financials and peer spreads from S&P Global, reading the underwriting workbook for ratios that breach policy, naming assumptions that conflict with the statements, and writing a brief with cell references, proposed changes and reasons. Its last sentence is "Show me the exceptions before I touch anything." This is the recommended prompt pattern for credit review with Claude.